**Q: Requirements to lead an MCP Working Group or Interest Group?**

For the Model Context Protocol project, SEP-2148 (MCP Contributor Ladder, created 2026-01-15) sets five requirements that apply to both Working Group (WG) Leads and Interest Group (IG) Facilitators:

1. Member status on the contributor ladder, at minimum
2. Demonstrated, sustained engagement with the group's scope
3. Good facilitation and communication skills
4. The ability to represent multiple perspectives fairly
5. Sponsorship of the group and its leadership by at least two Core Maintainers or one Lead Maintainer

The sponsorship covers both the group itself and the people who lead it. A single Core Maintainer is not enough, while one Lead Maintainer is. Maintainer status is not among the requirements.